When prompting Claude for a travel itinerary, two instructions belong in the request. The first asks Claude to search the web so that its recommendations are current. The second asks for realistic timing, meaning a schedule built around actual distances and the way a person moves through the day. A sample line for a Lisbon trip reads: "Research current recommendations and build a realistic 5-day itinerary with actual walking times, meal schedules, and weather considerations."